**Retrying a refused turn on another model through a batch**

*A call to `/v1/messages` was refused and I got a resumption token of type `available_on_other_model`. The retry isn't urgent, so I was going to queue it in tonight's Claude Message Batch. Any problem with that?*

Yes, that plan fails: a Message Batch doesn't accept this kind of token. With Resumable Messages (beta, header `resumption-2026-10-08`), a refusal on `/v1/messages` can return an `available_on_other_model` token, which is for retrying on a different model. Send that token to `/v1/messages`, and keep these retries out of your batch queue. The tokens you resend in batches are the ones with type `available` from batch requests that paused.